Two header habits from `0.x` stop working in v1 of the Anthropic Python SDK. Spelling a name with different capitalization no longer produces two header lines; the later spelling wins, so join the values with a comma if both are needed. Passing `bytes` as a value, which used to work despite the type annotations, now raises an error until it is decoded to `str`. Check the entries in `default_headers` and `extra_headers`.

```python
# Before (0.x)
client.messages.create(..., extra_headers={"X-Signature": signature_bytes})

# After (v1)
client.messages.create(..., extra_headers={"X-Signature": signature_bytes.decode()})
```